# The Champion Kit commands compared

Champion Kit, a Claude Code plugin for Claude Code champions, sorts its commands by purpose.

| Group | Command | Result |
| - | - | - |
| Run a play | `/champion-kit:hackathon` | A hack day planned from the real backlog, or as open-ended creative play with starter ideas |
| Run a play | `/champion-kit:office-hours` | Office hours, an agenda and a write-up of the answers, plus a calendar entry if the connector allows and the user approves |
| Run a play | `/champion-kit:patterns` | Repeats worth turning into rules or skills, and good practices worth spreading |
| Bring people along | `/champion-kit:climb` | The step that a teammate, the user or the team is on, and what to try next |
| Bring people along | `/champion-kit:faq` | An answer the team can find, built from repeat questions |
| Measure | `/champion-kit:maturity` | A polished, shareable HTML report, `ai-maturity-report.html` |

Both `climb` and `maturity` place people on steps, but for different audiences. The maturity command scores an organization, with evidence, on the plugin's steps of AI adoption, and its report covers teams. The climb command can help a single person choose a next step, and that stays between the person and the champion. According to the plugin's README, it never ranks people.

A seventh command, `/champion-kit:routines`, produces ready-to-paste `/schedule` lines for five recurring jobs: a weekly patterns digest, a monthly stale guidance check, a weekly question digest, a quarterly maturity check and a monthly lead update draft. Scheduled tasks are in research preview and run unattended in the cloud. For that reason each line limits what it reports, makes no edits and tells the session not to call connectors. The README advises keeping that wording and removing every connector possible when pasting.